To get an agent's answer into the Slack thread where it was requested, the Slack × Claude Managed Agents quickstart waits for the agent's session to go idle on Anthropic infrastructure. At that point it fetches the session with `sessions.retrieve`, reads the routing metadata stored on it, and sends the reply with Slack's `chat.postMessage`. The trigger is the `session.status_idled` event, and the route that receives it is `/managed-agents/webhook`.